To drop a header from a Claude API request made with the `anthropic` Python SDK 1.x, a developer needs the header's name but not its original capitalization. Suppose `default_headers` contains `X-Trace-Tag` and the removal names it `x-trace-tag`: the header still goes away, since 1.x ignores case when comparing names. The SDK's tool for such a removal is `omit`.